An example agent that plays a company's Chief of Staff needs a company to know about. Among the Claude Agent SDK recipes in Anthropic's claude-cookbooks repository on GitHub, that company is TechStart Inc, a sample business whose numbers, named people and decisions are all sample data. The description lives in the agent's project context file, which carries the heading "CLAUDE.md - Chief of Staff Context" and is found at `claude_agent_sdk/chief_of_staff_agent/CLAUDE.md`.